Before writing any application code, Mei wants a quick terminal check that her new admin credential can read a plugin marketplace in her Claude Enterprise organization. She has the marketplace's ID, which starts with `marketplace_`, and an Admin API key with the `read:plugins` scope.

One curl command against the Claude API's Get Plugin Marketplace endpoint, part of the Plugins API, does the job. She sets `MARKETPLACE_ID` to the ID and `ANTHROPIC_API_KEY` to her key, then runs:

```bash
curl https://api.anthropic.com/v1/organizations/plugin_marketplaces/$MARKETPLACE_ID \
    -H 'anthropic-version: 2026-10-21' \
    -H "Authorization: Bearer $ANTHROPIC_API_KEY"
```

The key travels as a bearer token in the `Authorization` header. The `anthropic-version` header is needed here because the command leaves out the optional `anthropic-beta: ce-plugins-2026-09-01` header. A successful call returns a 200 with a `PluginMarketplace` object in JSON.